# Worked example: reading two Claude Code `subagent_completed` events

Claude Code logs the OpenTelemetry event `claude_code.subagent_completed` when a subagent finishes. Suppose two arrive from a machine where `OTEL_LOG_TOOL_DETAILS` is not set. The values are illustrative.

| Attribute | Event A | Event B |
|---|---|---|
| `agent.source` | `projectSettings` | `plugin` |
| `plugin.name` | absent | `"third-party"` |
| `total_tool_uses` | 14 | 3 |
| `duration_ms` | 92000 | 11000 |
| `total_tokens` | 48000 | 9000 |

**Origin.** `agent.source` tells where the agent definition came from. It can be `built-in`, `plugin`, or the settings source behind a custom agent, such as `userSettings` or `projectSettings`. Agent A was defined in project settings. Agent B came from a plugin, so its event also has `plugin_id_hash` and `plugin.name`. The name reads `"third-party"` because the plugin is outside the official marketplace; an official one would appear verbatim, and `OTEL_LOG_TOOL_DETAILS=1` would reveal this one.

**Work done.** Agent A ran for 92 seconds, since `duration_ms` is in milliseconds, and made 14 tool calls over its entire run, not counting `SubagentHandback`. Two more attributes classify the run: `is_built_in` shows whether the agent is a built-in type, and `is_async` shows whether it ran in the background.

**Tokens.** The 48,000 figure is not what agent A consumed in total. It covers the final API request alone, adding input, cache creation, cache read and output tokens, and roughly equals the context size at the end.

**Models.** If `final_model` on event A differs from `model`, a mid-run switch such as a fallback occurred: `model` is what the subagent was resolved to run and `final_model` produced the last response. `model_swapped` states whether several models served its requests.